An engineering manager, Kwame, wants each Claude Code session reviewed as a whole before it wraps up. A fixed rule can't tell whether a question went unanswered, so he needs something that reads what happened.

"Advanced Hook Use Cases", from the hook-development skill of the plugin-dev toolkit, offers context-aware prompt hooks. A prompt hook gives instructions to the LLM, and according to the reference the LLM can read the transcript file at `$TRANSCRIPT_PATH` and decide from that context. The example attaches to `Stop` with matcher `"*"`:

```json
{
  "Stop": [
    {
      "matcher": "*",
      "hooks": [
        {
          "type": "prompt",
          "prompt": "Review the full transcript at $TRANSCRIPT_PATH. Check: 1) Were tests run after code changes? 2) Did the build succeed? 3) Were all user questions answered? 4) Is there any unfinished work? Return 'approve' only if everything is complete."
        }
      ]
    }
  ]
}
```

The prompt covers tests after code changes, the build, user questions and unfinished work, and it allows 'approve' only when everything is complete.